**Typing emoji by shortcode in Claude Code**

Inserting ❤️ into the Claude Code prompt input takes only the text `:heart:`, and a partial entry like `:hea` displays suggestions to choose from. Version 2.1.217 introduced this emoji shortcode autocomplete. Users who do not want their colon-prefixed text completed into emoji can turn the feature off with a setting named `emojiCompletionEnabled`.